Reading over a colleague's shoulder, a data analyst who writes occasional scripts notices a ruled-off block with a star in the middle of Claude's reply. She wonders what it is and how to tell such teaching notes apart from the rest of an answer.

The block comes from Explanatory Output Style, a plugin in the Claude marketplace that adds educational points about a codebase to Claude's responses. It places those points in a distinctive insight box with this format:

```
★ Insight ─────────────────────────────────────
[2-3 key educational points about the code]
─────────────────────────────────────────────────
```

The top line carries the "★ Insight" header followed by a horizontal line. The middle holds 2-3 key points about the code, and a second horizontal line closes the box. Anything between those two lines is the plugin's educational commentary.